The job-post-builder skill in Anthropic's small-business plugin requires "one focused clarifying question rather than a long form." Its gotchas file applies this to Phase 1: Claude should not ask again for details the user already supplied, such as role title, location and compensation. Instead it is told to extract them from the message, confirm them in a single sentence, and ask only for the fields that are genuinely missing. The file says redundant questions break trust and slow the workflow.